Legal documents tend to run long, and their fine print and specialized terminology make them tedious to get through. A developer who wants Claude to shorten such documents into their essential points has a worked tutorial in the Claude Cookbook that puts its emphasis on this kind of material while teaching document summarization in general. Alexander Bricken is the author, the publication date is August 7, 2024, and the title is "Summarization with Claude".